Priya maintains a Go service for a property manager. It needs to send lease documents to Anthropic's API, see what has been sent, fetch content back and clean up old items. She has started writing her own HTTP wrapper for each of those jobs.

The Anthropic Go SDK (anthropic-sdk-go) already covers them with its beta Files API, found under `client.Beta.Files`. It has five methods, and they match her list:

- `Upload` sends a file.
- `List` returns the files.
- `GetMetadata` returns one file's metadata.
- `Download` fetches a file's content.
- `Delete` removes a file.

All five follow one convention. The first argument is a `context.Context`, and the return values are a result and an `error`, so each call reads `result, err := client.Beta.Files.Method(ctx, ...)`. Because the API is beta, the path includes `Beta`, as in `client.Beta.Files.Upload`.